Before asking teammates to look at his changes, Devon wants Claude Code to check them. Some days he wants his uncommitted diff examined, and other days a pull request.

The `/code-review` command does both: it reviews the current diff or a PR. Claude Code 2.1.223 (August 6, 2026) made `/review` an alias of it, so either name works. The PR form is `/code-review <level> <pr#>`, where the level is the effort level.

```
/code-review high
/code-review high 482
/code-review ultra
```

The first line reviews the current diff at high effort, the second reviews PR 482, and the third runs a deep cloud review.

The same release changed the default: `/code-review` with no level reuses the level typed last. Devon changes it by typing a level, such as `/code-review high`.